**Comparing the two ways to gate hill-climb changes**

`approve_each_round` is a field in `_state.json`, the state file of `/claude-api hillclimb`. It settles when a person sees each edit that the loop makes to a Claude-powered app while tuning it against a fixed eval.

| | `false` (default behavior) | `true` |
|---|---|---|
| Order of events | the change is applied and evaluated, then reviewed | the diff is shown, then run only after a yes |
| What the person judges | the result | the proposed diff |
| Recommended for | artifacts outside the categories at right | customer-facing copy; legal, medical or regulated content; anything a human must own |

The setting changes only the gate. A representative approach runs the same way under both values: a fresh analyzer reads the transcripts of the train cases and offers one change, the change goes in, the entire case set is rerun, and a status table follows. That example limits itself to 8 rounds and reserves them for edits that can register above the eval's noise floor, the run-to-run variation in its score. Adding a rule or rewriting a section meets that bar, and rewording a line falls short.

Consider what a reviewer would see in the opening rounds. The example approach explores first, moving between tool descriptions, the system prompt and `effort` to learn which lever has the most room for improvement. With `true`, each of those exploratory edits arrives as a diff to accept or decline before its eval run. With `false`, the reviewer meets them after the fact, alongside their scores.

The third category in the table depends on the user's word. If the user has said that a person must own an artifact, per-round approval is the recommendation regardless of what kind of text it is.